A finance manager at a logistics company has added Anthropic's financial services plugins to Claude and is now searching the settings for a switch to turn them on. He has also started opening every message with a reminder to use the finance tools.

Neither step is needed. Once added, the financial services plugins activate automatically, and their Skills, the task-specific capabilities that come with the plugins, are applied when relevant to the work at hand. When he wants to call a particular Skill himself, he has two ways to do it during a session: type "/" or click the "+" button. For example, he can invoke the Skill that builds a DCF (discounted cash flow) valuation model by typing:

```
/dcf [company]
```

He replaces `[company]` with the business he wants valued.